**Q: Express route, MCP SDK v1, transport object created. What comes next inside the handler?**

Three steps follow, in the order shown by the Node/TypeScript guide in the mcp-builder skill of Anthropic's anthropics/skills repository. First, register a listener that closes the transport when the response closes. Second, connect the `McpServer` instance to the transport. Third, pass the request, the response and the request body to the transport. Here `transport` is the `StreamableHTTPServerTransport` created for this request in the `POST /mcp` route:

```typescript
res.on('close', () => transport.close());

await server.connect(transport);
await transport.handleRequest(req, res, req.body);
```

This is the Streamable HTTP pattern, recommended for remote servers. The guide covers v1 of `@modelcontextprotocol/sdk` and is meant only for projects that already depend on that version.